A plugin skill in Claude Cowork, such as /design-handoff from the Design plugin, is a starting point. You can customize it with your own practices and expertise, or save what you've done in a task as a skill of your own. One prompt covers both options:

```
Make what we've done in this task so far into a skill, or edit the /design-handoff skill with my feedback.
```

After a few minutes of conversation, the skill runs with your standards from then on.